**Architecture memo: where model and effort decisions belong in a Claude application**

Our Claude API service makes two latency-related choices at runtime, and each has its own scope.

**Model: fixed when a conversation starts.** Separate kinds of traffic may use separate Claude models, so routing by traffic type at the start of a conversation is allowed. Routing in the middle of one is not. A mid-conversation switch restarts the prompt cache, and for many pairs of models it also discards the thinking that the earlier model produced.

**Effort: adjustable between user turns.** Effort controls how many tokens the model spends. Its per-message form preserves the cached prefix, which makes it the tool for conversations that mix routine turns with hard ones. Only the turns that need more work receive a higher level. Restrictions on the per-message form, and the point at which a change takes effect, must be checked before a team builds on it.

**Who labels a turn as hard.** Where the application knows the task type, that knowledge sets the level. Otherwise a classifier does. A classifier adds its own wait and sometimes labels turns wrongly, and both are charged to the design when it is measured.

**Explicit levels.** Requests always state an effort level, because the default is not the same across Claude models.

**Adding a model to a route.** We treat this as a migration. Before anyone times a candidate, its breaking changes are applied in a test runner or behind a flag, so that the measurement reflects the configuration that would ship. The complete migration is carried out only for the model that we then adopt.